**Listing more than one plugin seed directory in Claude Code**

A colon on Unix, or a semicolon on Windows, joins several plugin seed directories into a single setting for Claude Code. Support for such a list dates from March 18, 2026, when release 2.1.79 extended the environment variable `CLAUDE_CODE_PLUGIN_SEED_DIR` to accept it. On Windows, a value with two directories looks like this:

```
C:\seed-a;C:\seed-b
```